**Backoff has always cleared my 429s. On Claude Platform on AWS, late in the month, retries have failed for hours. What's different?**

You may have reached your usage tier's monthly spend cap. The Start, Build, and Scale tiers on Claude Platform on AWS each have one, and once an organization's usage for the calendar month hits it, API requests return HTTP 429.

Backoff can't clear this kind of 429. Requests keep failing until one of two things happens: the clock reaches 00:00 UTC on the first day of next month, or your organization moves up a tier. To get access back before the month rolls over, or to have a larger cap, request a higher tier from Anthropic.